Approving or rejecting a manual gate in CloudBees Unify, a DevSecOps platform, corresponds by name to the tools `automation_approve_manual_gate` and `automation_reject_manual_gate`. The names `automation_jobs_list` and `automation_pending_tasks_list` refer to listing jobs and pending tasks, while `automation_trigger_by_branch`, `automation_rerun` and `automation_stop` refer to triggering by branch, rerunning and stopping. All of these automation tools are listed for AI agents under the CloudBees Unify MCP Server, a connector on the Claude marketplace.